**Our teams already handle sign-in, invoices and policy controls through Azure. If we start using Claude through Microsoft Foundry, I'm assuming those same controls apply. Have I got that right?**

Yes, for Claude hosted on Azure in Microsoft Foundry, that is how Anthropic describes it. Its changelog entry on general availability says: "You use Claude with the Azure authentication, billing, and governance controls your teams already use." Three areas are named there. Authentication is Azure's, billing is Azure's, and governance relies on the Azure controls that a customer's teams have in place. The statement was made about the generally available offering, in which Claude models run hosted on Azure.